**UTMB and the scale of Claude-based screening**

The University of Texas Medical Branch (UTMB) has a patient population of more than 1 million that is now being screened by protocols built on Claude, according to Anthropic's case study. The screening looks for candidates for intervention. The same case study reports a second figure: Qualified Health, a healthcare AI platform, and the University of Texas System screen a 2 million patient population to identify candidates for life-saving interventions.